*During our database migration this weekend, the hourly Claude Managed Agents job has to stay quiet. I'd still like to kick it off by hand once to check the new database. Possible?*

Pausing gives you both. Call PauseDeployment on the scheduled deployment, the `depl_` object that holds your cron schedule:

```
POST /v1/deployments/{deployment_id}/pause
```

Scheduled triggers are then suppressed, but manual runs remain allowed, so your one-off check can go through `POST /v1/deployments/{deployment_id}/run`. A pause is reversible: when the migration ends, `POST /v1/deployments/{deployment_id}/unpause` brings the schedule back from its next occurrence. Don't use archive for this, since archiving is terminal. These beta endpoints take the `anthropic-beta: managed-agents-2026-04-01` header.